Which sessions need their files saved in self-hosted Claude Managed Agents depends on what you're doing. Restoring a database backup endangers the sessions created after that backup. Redeploying release 0.16.x or earlier endangers all sessions that ran after the upgrade, including ones created before it. In either case, copy the `/workspace` files that you want to keep into one `.tar` file for each session. In a restore, finish copying before the sandboxes are started.